A software developer at a partner firm has been told she will sit a supervised exam on Claude in the coming months. She does not want to walk in cold, and she asks a teammate where people go to study for it.

The teammate points her to the Anthropic Partner Academy, where certification preparation courses are available. These courses prepare candidates for the role-based Claude certifications that Claude Partner Network members can earn: Claude Certified Associate: Foundations, Claude Certified Developer: Foundations, Claude Certified Architect: Foundations, and Claude Certified Architect: Professional. Studying and testing happen in different places. The courses sit in the Anthropic Partner Academy, while the exams, which are proctored and identity-verified, are delivered through Pearson Professional Assessments. Passing the exam earns her a digital badge.